To show a new kind of structured data in the email-agent demo from the anthropics/claude-agent-sdk-demos repository, a developer first describes the data in a UI state template. Next comes a React component that renders it, followed by an entry for that component in `ComponentRegistry.ts`. The last piece is an action that updates the state. Those four steps are how a custom component is added to the demo's UI State and Components System.